Detecting the first time a Claude Code `spawn-runner` hook sees a session cannot be done reliably from the spawn reason. In a self-hosted environment (public beta, Team and Enterprise plans), a fixed-fleet or standby runner may hold a session before the hook is ever asked to start a runner for it, and the hook's first request can then report `runner_lost`. The `CLAUDE_RUNNER_SPAWN_REASON` value that does denote a new session's opening spawn request, and needs no follow-up, is `session_created`. Orchestrators provide the variable on Claude Code v2.1.318 or later.